**`/status` for refused feedback credentials in Claude Code**

Run at the Claude Code prompt, `/status` shows which login, token, or API key the current session sends. It is the command to use when a report from the `/feedback`, `/bug`, or `/share` dialog fails with `Couldn't send feedback` and the message continues with either `: the sign-in this session uses is not allowed to send feedback` or `: the server did not accept the credentials this session uses`. Both endings mean the credentials were refused.